The `structured-outputs-2025-11-13` beta header decides whether Claude Sonnet 5.6 rejects the deprecated `output_format` parameter: a Messages API request that sends `output_format` without the header gets a 400 error. This matters for structured outputs code coming from Claude Sonnet 4.5 or Claude Haiku 4.5. The fix is to move the value into `output_config.format`. SDK spellings differ: Ruby uses `output_config.format_`, Java and PHP use `outputConfig.format`, and C# and Go use `OutputConfig.Format`.